A solutions engineer at an AWS consulting firm is drawing a diagram of a client's Claude deployments and wants to mark which ones can have misuse monitoring, and where the monitored data would sit.

The offering to look at is Anthropic's Enterprise Frontier Safeguards (EFS), in which automated safety monitoring analyzes data stored directly on infrastructure controlled by the customer. Three status notes from Anthropic's re:Invent announcement belong on his diagram. EFS was in public beta, and only for eligible customers. It was also to become available in AWS AI Factories, the route that brings Claude into a customer's own data center. And it did not cover Claude Managed Agents sessions at that time, so any long-running agents built that way should be drawn outside its coverage.